A CTO worries that starting with a basic AI agent setup will mean throwing it away when traffic grows or standards rise. According to Anthropic's article "Common workflow patterns for AI agents—and when to use them" (March 5, 2026), the three workflow patterns give clear upgrade paths as requirements change. Those patterns are sequential (tasks in a fixed order), parallel (independent tasks run simultaneously) and evaluator-optimizer (a generate-evaluate-refine loop). A sequential workflow can incorporate parallel processing at its bottleneck stages. An agentic approach can add evaluation when quality standards tighten. Because the patterns are modular, Anthropic says complete rewrites won't be needed. The CTO can ship a simple pipeline now, parallelize the slow stage if it becomes a bottleneck, and add an evaluating agent if the quality bar goes up.